**Get chat messages (Claude Compliance API)**

Get chat messages is an endpoint of the Claude Compliance API that retrieves the message history and file metadata for one specific chat. It uses the GET method, and the chat is chosen by the path parameter `claude_chat_id`, a string holding a tagged ID such as `claude_chat_abc123`.

```
GET /v1/compliance/apps/chats/{claude_chat_id}/messages
```